A 404 from a cross-organization plugin archive download can mean that the requested organization is not a child of the key's parent, or that Anthropic's Plugins API is unavailable there. A 400 can mean the identifier was malformed, since only an organization UUID or an ID prefixed `org_` is valid. Both responses on the Download Plugin Version Archive endpoint, which Claude Enterprise organizations use, trace back to the `organization_id` query parameter.